**When Claude's review must be dismissed by hand**

GitHub sometimes refuses to let Claude Approvals dismiss an approving review that Claude left on a pull request. The review then remains, and a person has to remove it: either you, or someone with the right to dismiss reviews on that branch. You can recognize this situation from the text beside the **Claude Approvals** check's name, which reads **Claude's approval still stands; dismiss it**.